**Q: To save time, can I fire off a rollback and a fixed build for the same plugin simultaneously?**

Send them one after the other. The Claude Enterprise Plugins API allows one upload or served-version change in progress on a given plugin at a time, and a rollback is a served-version change. If your upload to `POST /v1/organizations/plugins/{plugin_id}/versions` arrives while the rollback, or another upload, is still running, it gets a `409` that has no `error_code`. The rollback request can receive the same response if the upload got there first.

That conflict is temporary, so retry shortly. Check for an `error_code` before retrying, because `409 skill_name_taken` is a different problem and needs a rename or a removal. A rollback also pins the plugin, so the fixed build is stored unserved until someone chooses it.